**Q: I work in enablement, so I'm curious: when Asana's Slack agent gets the same product question over and over, does anyone on my side of the house ever hear about it?**

They do. Asana uses an agent to answer the product questions that sellers and customer success staff post in a shared Slack channel. When a question keeps coming up and the agent keeps posting the same record, it creates a task for the enablement team to update the training material and documentation. Anthropic's September 29, 2026 article on Asana says the process frees that team for strategic, higher-priority work. Many questions on one topic around a new product also signal where extra training or information is needed.